**Q: Looking at a Claude request for Google-managed Google Cloud, and the JSON has no `model` field. How does it know which model to run?**

The URL names the model. The Google Cloud (Google managed) example for the beta Create a Message endpoint (Messages API) is sent to:

```
https://aiplatform.googleapis.com/v1/projects/$ANTHROPIC_VERTEX_PROJECT_ID/locations/global/publishers/anthropic/models/claude-opus-5-5:rawPredict
```

The model ID, `claude-opus-5-5`, comes after `publishers/anthropic/models/` and directly before `:rawPredict`. The example's JSON body leaves `model` out. The project ID is also in the path, read from `$ANTHROPIC_VERTEX_PROJECT_ID`, and the location segment is `global`. Google Cloud (Anthropic managed) works differently: its example uses the host `claude.googleapis.com` and keeps `"model": "claude-opus-5-5"` in the body.